**Readable labels on a rate limit dashboard**

Samuel administers his company's Claude organization and keeps a Ruby dashboard of rate limits. It reads `group_type` and maps each value to a friendly label through a lookup table that he edits by hand.

Version 1.72.0 (2026-09-18) of the Anthropic Ruby SDK added `group` with a `display_name` to rate limits. Samuel can show that `display_name` and retire his table. He has a second reason to switch: the same release deprecated `group_type`, so new code should read `group` instead.

His dashboard also has a per-workspace view, which a later release extended. Version 1.74.0 (2026-09-28) added `include_inherited` and `source` to workspace rate limits. Moving to 1.74.0 or later gives Samuel both sets of changes: `group` with `display_name`, plus `include_inherited` and `source`.